**Is there any case where a Claude Code cloud session shows up in the Compliance API's session endpoints?**

One: when it belongs to a project in the new projects experience. Claude Code cloud sessions, including Claude Code cloud scheduled tasks, run on cloud infrastructure instead of the user's machine. Running in the cloud does not make them remote sessions, so outside a project the session endpoints do not return them.

The remote family (`/v1/compliance/apps/sessions/remote`) covers only Cowork, Claude Tag, Claude Duet, and the new projects experience. Sessions in the new projects experience carry the `product_surface` value `claude_projects`, and their coverage is in beta. All of this applies to Claude Enterprise organizations, the only ones with access.